A museum's audio guide builder generates narration tracks in jobs that run for several minutes. Its developer records unfinished jobs in his own database and wonders whether the Claude API would hold a second copy if Claude kept chatting with curators during a job.

Async tools on the Messages API let his application answer the slow call with a `tool_result` block whose `status` is `"running"` and send the outcome later. Without a message thread, the feature adds no storage of its own. The API reads a call's state only from the conversation, so his database still tracks the running calls.

Using a message thread changes this. Message threads aren't eligible for zero data retention (ZDR), so the thread's own retention applies to the whole conversation, running calls included. Off a thread, async tools are ZDR eligible, with restrictions for Covered Models.